**The grader changed and the pass rate jumped**

After someone edits the scoring logic of a Claude API eval, the pass rate rises. Setting the new figure beside the old one shows nothing, because results on either side of a grader change cannot be compared. An eval that stays trustworthy across months has a specified environment, pinned dependencies, and cases versioned together with their grader. These practices make up the requirement that an eval be reproducible over time.